**Reusing a recorded MCP tool list on later turns**

On a follow-up turn, the Claude API's beta Model Context Protocol (MCP) connector can skip asking a server for its tools and use the list it recorded earlier. Two things make that happen. The earlier assistant message goes back exactly as received, and the beta header stays the same, whether it was `mcp-client-2026-11-21` or `mcp-client-2026-09-15`. The record lives inside that assistant message, in its `mcp_tool_listing` block.